**Q: I'm writing a test for our vault credential setup code. What values can I expect on a brand-new credential for the archive field, the timestamps and the labels I sent?**

Going by the sample response for Create a Credential in the Claude API's Managed Agents beta, a freshly created vault credential has `archived_at` set to `null`, which means it has not been archived. Its `created_at` and `updated_at` fields carry an identical RFC 3339 timestamp, `2026-03-15T10:00:00Z` in the sample.

The descriptive fields come back as they were sent. A request with `"display_name": "Example credential"` and `"metadata": {"environment": "production"}` produces a response with exactly those values. `display_name` is the human-readable name, and `metadata` holds arbitrary key-value pairs of strings.